# How to add an MCP server in Claude Code without putting its token on the command line

An MCP server's JSON definition can contain a token. Claude Code 2.1.327 (November 17, 2026) added a form of `claude mcp add-json` that reads the definition from stdin, so that the token does not have to be typed as an argument.

**1. Supply the JSON on stdin.** Save the definition in a file, and put a single `-` after the server name:

```bash
claude mcp add-json tracker - < tracker.json
```

Run this from an ordinary shell. The stdin form is not available inside a Claude Code session.

**2. Check `.mcp.json` before adding a project server.** The same release changed `claude mcp add --scope project`. When `.mcp.json` lists its servers at the top level and has no `mcpServers` key, the command stops, where earlier versions overwrote the file. If it stops, look at how the file is laid out.

**3. Look at `/status` and `/config` when the surrounding setup misbehaves.** Version 2.1.327 gave `/status` a list of problems: broken agent, skill, command and output style files, keybinding errors, an unavailable sandbox, ignored permission settings, and hook matchers that never match. It also added a note in `/config` on any row that other settings override.

**4. Know what the server logs hold.** An elicitation request is an MCP server's request for input. From 2.1.327, MCP server logs recorded the mode, the action and the field names of elicitation requests and hook answers, and stopped recording their full contents. A log shows which fields were involved, not everything that was in them.